A client that checks an organization's Access Transparency log on Claude Platform can work out each proof on its own side from hashes it has downloaded. This is possible because the beta log is published as signed checkpoints together with tiles, which are static files of hashes and entries that can be cached. The layout comes from an open specification, so existing tools written for it understand the checkpoints, tiles, and proofs. Its name is C2SP tlog-tiles, published at https://c2sp.org/tlog-tiles.